**Eleven fields that describe a trial forecast**

Eleven top-level fields define a forecast's setup. `title`, `scope_label` and `public_thesis` name and restate the work. `focal_trial`, `indication`, `target` and `asset` identify the trial, the disease, the drug's biological target and the drug under test. `report`, `simulation` and `registry` configure the report, the trial to simulate and the searches for evidence, while `notes` records how the request was read. Together they form `project.json`, which the Clinical Trial Forecast skill's `forecast_scope.md` prompt (anthropics/life-sciences) wants returned as JSON that matches the project schema exactly.